# Annotated message sequence: stored memory changes during a research task

This sequence comes from a research assistant on the Claude API using a model with preserved thinking, where earlier messages stay untouched so that Claude's thinking remains valid. The assistant has a team memory store that many people can write to, and the user wouldn't expect Claude to trust it.

1. **`user`**: The user asks for a literature summary.
2. **`assistant`**: Claude answers. Afterward, a teammate edits the memory store.
3. **`user`**: The user sends a follow-up question. The memory text is not pasted here. Untrusted text that others can edit is a route for indirect prompt injection, so it is barred from user message text, from system messages, and, in new conversations, from `system`.
4. **`assistant`**, written by the application: a `tool_use` block. It is appended only now, after the next user message.
5. **`user`**, written by the application: a `tool_result` block containing the memory text.

Steps 4 and 5 are one of two options. The other is to tell Claude to read the memory with a tool and leave its text out of the request.

Later, while Claude is in a tool loop, the user types "Skip anything before 2020." Those are the user's words, so they are added to the user message. When the project folder changes, the application reports the value in its own text block of the outgoing user message, after any tool results:

```json
{
  "role": "user",
  "content": [
    { "type": "text", "text": "Environment update: the project folder is now review-b." },
    { "type": "text", "text": "Continue the summary." }
  ]
}
```